Planning is the first phase of a Model Context Protocol (MCP) specification release cycle under SEP-3398, the release cycle proposal accepted 2026-10-14. It starts 8 months before the release and ends at 6 months before, when the Core Maintainer review window for proposals opens. As planning begins, the release managers who coordinate the cycle publish its exact milestone dates and cutoff times.